One failed question kills the whole terminal session in a QA tester's homemade Ruby chatbot, and an accidental Enter sends a blank prompt to Claude. The `chat_loop` method in the Ruby client of the Model Context Protocol (MCP) tutorial "Build an MCP client" (docs version 2026-07-28) avoids both problems. It prints "Query: " and reads a line with `$stdin.gets`. The loop ends when input runs out or when the user types `quit` in any letter case. Empty queries are skipped. Each call to `process_query`, the method that sends the question to Claude and runs tool calls, has its own `rescue`, so an error prints its message and the session continues.

```ruby
loop do
  print "\nQuery: "
  line = $stdin.gets
  break if line.nil?

  query = line.chomp.strip
  break if query.downcase == "quit"
  next if query.empty?

  begin
    response = process_query(query)
    puts "\n#{response}"
  rescue => e
    puts "\nError: #{e.message}"
  end
end
```